**Briefing: Team Administration in the DataCamp Plugin for Claude**

**What it is.** The Claude marketplace carries a DataCamp plugin at claude.com/marketplace/plugins/datacamp, presented as "DataCamp catalog and team admin for your AI assistant." This briefing covers the team admin side and two families of tools, those for group assignments and those for custom tracks.

**Access condition.** Team admin is available only after the user authenticates. From that point, the listing says, the user can manage groups, members, and assignments.

**Reporting.** Authentication also opens live reporting on progress, engagement, and adoption. The stated purpose of these reports is to track how learning is landing across the organization.

**Group assignment tools.** Four listed tools carry `group_assignment` in their names. They are `create_group_assignment`, `add_member_to_group_assignment`, `archive_group_assignment`, and `delete_group_assignment`, which between them use the verbs create, add, archive, and delete.

**Custom track tools.** Six listed tools carry `custom_track` in their names. Three use action verbs on the track itself: `create_custom_track`, `edit_custom_track`, and `archive_custom_track`. Two begin with `get`, namely `get_custom_track` and `get_custom_track_enrollees`. The sixth, `create_custom_track_external_resource`, is named for an external resource.

**How the two families compare.** Both have a create tool and an archive tool. People appear in the names differently, as a member in `add_member_to_group_assignment` and as enrollees in `get_custom_track_enrollees`.